On 2026-03-26, a Model Context Protocol (MCP) community group logged its initial charter, covering work on what a Server Card is, which format the document follows and how clients find it for a given server. The group whose changelog opened with that date was the MCP Server Card Working Group.